The writing-hookify-rules skill in the hookify plugin (anthropics/claude-plugins-official) says to test a regex pattern before putting it into a rule. Its first method is a one-line Python check, in which `your_pattern` and `test text` are placeholders for the pattern and a sample string:

```bash
python3 -c "import re; print(re.search(r'your_pattern', 'test text'))"
```

As an alternative, the skill suggests an online regex tester such as regex101.com, set to the Python flavor.